No output marks the moment when a Claude Managed Agents (beta) event stream connects in Anthropic's `ant` CLI, so a script has no printed signal to wait for. An event sent immediately after launching `ant beta:sessions:events stream` can therefore still be missed, even though the stream command was started first. To cover that gap, the interactive session loop (which needs `ant` 2.14.1 or later and `jq`) delays `ant beta:sessions:events send` by one second, using `sleep 1`.